Jaleh Rezaei, CEO and Co-founder of Mutiny, regarded the upgrade to Claude Opus as an inflection point for her company, which builds AI agents that generate pitch decks, deal rooms and business cases for sales teams. In Anthropic's case study on Mutiny she said: "Once we put in Opus, the product worked. It enabled us to have a public launch."